**Q: What do I set to actually read Claude Sonnet 5.5's reasoning in the API response?**

Add `"display": "summarized"` to the `thinking` parameter. The Claude API then returns a summary of Claude's thinking in the response's thinking blocks. Without it, Claude Sonnet 5.5 (`claude-sonnet-5-5`) uses the default, `"omitted"`, and the thinking text is empty. With the Anthropic Python SDK:

```python
import anthropic

client = anthropic.Anthropic()
response = client.messages.create(
    model="claude-sonnet-5-5",
    max_tokens=16000,
    thinking={"type": "adaptive", "display": "summarized"},
    messages=[{"role": "user", "content": "Schedule five talks in five slots."}],
)
for block in response.content:
    if block.type == "thinking":
        print(block.thinking)
```

The type `"adaptive"` means that Claude Sonnet 5.5 decides how much to think on each request. It may skip thinking on a prompt, and then there is no thinking block to print.